Overlap deflation keeps a ranked list of Claude API savings ceilings honest. A ceiling is the most one cost lever could save, and ceilings that claim the same tokens are mutually exclusive. The procedure has three steps: compute each ceiling unconditionally, as though no other lever existed; rank the levers; then reduce each ceiling by its overlap with the levers ranked above it. Done this way, the shortlist can never add up to more than the bill.